Claude Code on the web received two user-facing updates, among others, in the 2.1.269 release. A message queued in a cloud session can now be taken back before Claude reads it: the user removes it from the queue, or presses Esc or Up, and the text returns to the message box. For Free-plan users, claude.ai/code now opens the plans page with a path to upgrade, replacing a "Disabled by org admin" page that offered no way forward.